**Q: I wrote an allow rule `Skill(anthropic-skills:*)`. Am I right that it only covers skills synced from claude.ai, and not some plugin that happens to use that name?**

Correct. Claude Code 2.1.282 changed `Skill(anthropic-skills:*)` allow rules to cover only skills synced from claude.ai. Plugins or other skills that merely use such a name are not covered.

Version 2.1.282 applied the same narrowing to `Skill(claude-ai:*)`, but that part was undone in the next release. Claude Code 2.1.283 reverted the reservation of the `claude-ai` name, so `Skill(claude-ai:*)` rules are ordinary prefix rules again. That revert named only `claude-ai`, not `anthropic-skills`.